A platform administrator manages a workspace whose jobs usually run in one geographic region. A teammate is preparing a batch of catalog descriptions and wants a handful of those requests processed in a different region, without changing anything for the rest of the workspace.

The Claude API's beta Create a Message Batch endpoint (`POST /v1/messages/batches`) handles this per request. Each entry's `params` can include `inference_geo`, an optional string that specifies the geographic region for inference processing:

```json
{"inference_geo": "<region>"}
```

The teammate adds it only to the requests that need another region. Every request that leaves `inference_geo` out uses the workspace's `default_inference_geo`, so the rest of the batch follows the workspace default.